**Before I wire up hosted MCP servers for my agent, what token should I ask each vendor's admin for? I was going to request normal API keys.**

Ask about OAuth instead. Hosted MCP (Model Context Protocol) servers such as `mcp.notion.com` and `mcp.linear.app` typically require OAuth bearer tokens, which come from a different auth system than the service's native REST API keys. Storing a REST key in a Claude Managed Agents vault, the credential store that Anthropic manages, should not be expected to authenticate the vendor's MCP server.

Notion is a concrete case. An integration token with the `ntn_` prefix authenticates against Notion's REST API, yet it will not work as a vault credential for the Notion MCP server. An invalid credential doesn't block session creation; it surfaces as a `session.error` event.